**Token endpoint response fields in Sign in with Claude**

The response from `https://auth.claude.com/v1/oauth/token` in Sign in with Claude (beta) has five fields, as in this example for the scopes `openid email`:

```json
{
  "access_token": "EXAMPLE_ACCESS_TOKEN",
  "token_type": "Bearer",
  "expires_in": 3600,
  "id_token": "EXAMPLE_ID_TOKEN",
  "scope": "openid email"
}
```

`id_token` is the one that signs a user in. It holds claims, meaning facts about the user, and must be validated before any of them are used. `access_token` isn't needed for sign-in.